Imagine updating a channel's settings through the Claude Tag API and getting `404`. Before you suspect the ID in the path, read `error.details.error_code`. If the value in `settings.environment_id` matches no environment or runner pool that your organization can use there, the setting is what needs fixing, and the code is `environment_not_found`. Among the settings and channel errors, only this one departs from status `400`. The Claude Tag API is in beta and restricted to Claude Enterprise organizations.